**Shift+Tab, Ctrl+C and double Esc in Claude Code**

These three keyboard shortcuts control a running Claude Code session. Shift+Tab cycles the permission modes, which set how much Claude may do without asking; the most used are `default`, `acceptEdits` and `plan`. Ctrl+C stops Claude in the middle of a task. Pressing Esc twice opens the rewind menu, where you pick an earlier point in the conversation to roll back to, including the file changes Claude made along the way.